**OneLogin SAML app for Claude: initiator and nameID format?**

Set SAML initiator to **Service Provider** and SAML nameID format to **Email**. You choose both while configuring the SAML settings of the "SAML Custom Connector (Advanced)" application that you created for Claude in the OneLogin Admin portal. This is the same step in which you enter the Audience (EntityID), ACS (Consumer) URL, and ACS URL Validator from the WorkOS setup flow in your Claude organization's settings. The two settings hold for OneLogin single sign-on (SSO) on Claude Team plans, Enterprise plans, and Console organizations that have a parent organization.